A TypeScript developer at a ski resort is building a snow-report agent. It must install Python libraries and talk to the MCP servers configured on the agent, with other outbound traffic blocked, and she has no wish to run servers herself.

Claude Managed Agents covers this with a cloud environment, a reusable template for containers in Anthropic's infrastructure:

```ts
const env = await client.beta.environments.create({
  name: "my_env",
  config: {
    type: "cloud",
    networking: { type: "limited", allow_package_managers: true, allow_mcp_servers: true },
  },
});
```

The `limited` policy denies by default. `allow_package_managers: true` opens registries such as PyPI and npm, and `allow_mcp_servers: true` permits the agent's configured MCP endpoints without listing their hosts. Both default to `false`, so she has to set them. The call lives under `client.beta`, and the SDK adds `managed-agents-2026-04-01` on its own.